# Design note: what the MCP Inspector validates in a load scenario, and when

A load scenario is the JSON file passed to the MCP Inspector's `--load-scenario` flag. It describes a weighted mix of requests, and its mistakes surface at three different moments.

**Before connecting: the file.** The accepted shapes are an object with a `steps` array or a bare array. A step looks like this:

```json
{ "name": "search", "method": "tools/call", "tool": "search", "args": { "query": "mcp" }, "weight": 7 }
```

The key set is closed. `method` and one target (`tool`, `uri` or `prompt`) define the call. `args` is optional for tools and prompts, `meta` optionally supplies the request's `_meta`, `weight` is a positive number with a default of `1`, and `name` is optional. Any other key is rejected. The strictness guards against typos: a step with `"argument"` would otherwise run with no arguments and give no sign of it. All file problems exit `1` with `load_scenario_invalid` while nothing is connected yet.

**Before the clock starts: tools.** Tool steps are checked up front, and a missing tool exits `5` with `tool_not_found`.

**During the run: resources and prompts.** These are deliberately left unchecked, because a server may serve URIs or prompts that it doesn't list. A bad `uri` or `prompt` appears as that step's `errors`.

The summary makes this last case visible. Besides the top-level totals, it has a `steps` array in which each entry gives the step's `name`, `method`, `target` and `weight`, followed by counts, rates, latencies and messages for that step only. Thresholds are judged against the top-level totals, meaning the whole mix, so the `steps` entries are where to see which step failed.